**Q: Claude Code fails to restart itself every time I use `/tui`. How can I see the underlying cause before filing a report?**

Capture it in a debug file. Launch Claude Code from your shell like this:

```bash
claude --debug-file claude-debug.log
```

Then trigger the restart from that session, for example by switching renderers with `/tui fullscreen`. If it fails, open `claude-debug.log` in the directory you started from and find the line containing `Failed to relaunch:`. That line holds the operating system's error, and it's the one to include when you report the problem.